Claude Tag Bundle plugin writes in the beta Claude Tag API (Claude Enterprise only) discard every plugin missing from the request. That includes a plugin someone added in claude.ai after you last read the list, so build each update from a fresh read, with one ID added or left out. Sending an empty list takes away all of the Bundle's plugins. A Bundle is what gives Claude its tools in Slack channels and workspaces.